**Am I right that the Cafeteria connector needs its own login, and that a colleague at another company could get different answers to the same question?**

Right on both counts. The Cafeteria connector for Claude requires a Cafeteria account, and sign-in uses OAuth. Every query is then scoped server-side to the tables your organization is licensed for, which means the restriction is applied on the server. Results depend on two things: the data available to your organization and the filters you choose. Someone at an organization licensed for different tables, or someone applying different age, gender or state filters, could therefore see different results.